Say you began self-hosting Claude Managed Agents (beta) with the `ant` CLI worker, and your agent now gains tools of its own. The CLI worker lacks custom tool support, so it no longer fits. The ready-made replacement is an SDK worker, and all three languages qualify: Python, TypeScript and Go each support custom tools. Always-on polling is still available after the switch, since the SDK workers offer it too.